**`thinking_dropped`**

`thinking_dropped` is an entry type in the `input_transformations` array of a beta Messages API response. It reports that a block from the request's `messages` failed a binding check and was therefore removed from the prompt, so the model never saw it. Three block types can be reported this way: `thinking`, `redacted_thinking` and `connector_text`. The entry's `reason` says which check caused the removal. You receive these entries only when the request includes `anthropic-beta: thinking-binding-controls-2026-08-01`.

```json
{"type": "thinking_dropped", "path": "messages.1.content.0", "reason": "organization_binding_mismatch"}
```